A sales analyst messages Claude privately in Slack many times a day and wonders whether she is eating into the budget her whole company shares. She has started rationing her questions.

With Claude Tag (Claude in Slack, on Team and Enterprise plans), the answer depends on whether she has connected a Claude account. If she has, a one-to-one DM runs on her own claude.ai account instead of a channel's setup. It follows her seat's usual usage limits, takes nothing from the organization's usage balance (the amount an Owner funds for shared work), and falls outside the organization's spend limit. For it to work, her seat must include Claude Code or, on Enterprise, have Cowork access on a **Standard** seat or a usage-based **Chat** seat.

A DM from a colleague who hasn't connected an account is different: it can draw from the usage balance, for a limited time.